**Two messages in place of two hundred**

An application holds a 200-message research session with Claude Fable 5.1 and writes its own summary of it. The next request to the Claude API contains exactly two items of history: that summary and the user's newest turn. Because every old assistant turn is gone, the request holds no thinking blocks, and the prefix check has nothing to fail. Thinking starts over from the condensed material. This is one way to do client-side compaction, and it depends on keeping nothing else from the old history.